ARIA (Adaptive Runtime Intelligence), the factory maintenance system that won Best Use of Claude Managed Agents at Anthropic's Built with Opus 4.7 Claude Code hackathon, is set up in two steps: a maintenance engineer uploads a manufacturer's PDF and answers four plain-language calibration questions. Within 15 minutes the plant is profiled. From there, five agents watch live signals. If one detects a failure or predicts that one is imminent, it produces a work order analyzing component, failure mode, urgency, parts and intervention window.